A sailing-school booking service plans an alarm for the day an outside party turns off versioning or rewrites the expiry rules on the bucket behind its Claude assistant. The maintenance role that Anthropic assumes has no grant to make such changes. In the CloudFormation template for a customer-held Amazon S3 bucket with Claude Platform's Enterprise Frontier Safeguards (EFS), that role's `ReadBucketConfiguration` statement consists of `Get` actions only:

```yaml
Action: ["s3:GetBucketLocation", "s3:GetBucketVersioning", "s3:GetLifecycleConfiguration", "s3:GetEncryptionConfiguration", "s3:GetBucketPublicAccessBlock", "s3:GetBucketOwnershipControls", "s3:GetBucketObjectLockConfiguration", "s3:GetBucketRequestPayment", "s3:GetReplicationConfiguration", "s3:GetMetricsConfiguration", "s3:GetInventoryConfiguration", "s3:GetBucketPolicy"]
```

Anthropic can look at location, versioning, lifecycle, encryption, public access block, ownership controls, Object Lock, request payment, replication, metrics and inventory settings, plus the bucket policy, but cannot alter them through this grant. The school's own staff should leave the configuration alone too: apart from setting `ReviewExpiryDays`, it is not to be edited after deployment.